**Keeping giant results out from the start**

Rafael's sales-reporting agent on the Claude API queries an order system, and each call returns thousands of rows. He already removes old results as the session goes on, but he would rather the rows never reached the model's context.

Programmatic tool calling (PTC) fits that goal. It runs tools inside a program that the model authors, which prevents large results from entering the context at all.

What Rafael does now resembles tool-result clearing, a different approach to the same tool-bloat problem. Clearing acts afterward: results enter the context, and old, re-fetchable ones are dropped later while the record of the call remains. PTC acts beforehand by keeping large results out of the window entirely. Because Rafael's complaint is that the rows arrive in context in the first place, PTC is the feature for him to look at.